**A custom role can't exempt someone from a mobile app block**

Giving a user a custom role with a looser option doesn't restore Claude Mobile apps that the organization has blocked, since roles can only tighten the restriction. Likewise, a person with several custom roles is blocked if just one of them restricts. The strictest option wins whenever custom roles, which can carry restrictions on Enterprise plans, disagree with the organization's Mobile app restriction setting.